**Stuck on tool or property descriptions?**

Writing descriptions for a tool schema can stall, whether the text concerns the tool itself or one of its properties (the function's arguments). A developer in that position, building a tool for use on Amazon Bedrock, already has useful material at hand: the function's code. The way forward is to take that function, request descriptions for it, and let a model draft the wording. The model to paste it into is Claude.